**Troubleshooting checklist: credentials and certificates in a local MCP tunnel**

These checks cover the Docker Compose quickstart for MCP tunnels on Claude Platform (research preview) with manually provisioned credentials.

**The Claude Console shows "Needs certificate".** The tunnel proxy terminates inner TLS with a certificate signed by a CA that you control, and the CA certificate has to be added in the Console. Click **Add certificate** on the tunnel detail page, then upload or paste `data/ca.crt`.

**You want to confirm how the CA was made.** The command is `openssl req -x509 -newkey rsa:2048 -nodes -keyout data/ca.key -out data/ca.crt -days 3650 -subj "/CN=mcp-tunnel-ca"`, plus three `-addext` values: `basicConstraints=critical,CA:TRUE`, `keyUsage=critical,keyCertSign,cRLSign` and `subjectKeyIdentifier=hash`.

**You want to confirm the server certificate.** `data/tls.crt` pairs with the RSA 2048 key `data/tls.key`, carries `CN=${TUNNEL_DOMAIN}` and is signed by the CA for 90 days. Its extension file reads:

```
subjectAltName = DNS:${TUNNEL_DOMAIN},DNS:*.${TUNNEL_DOMAIN}
authorityKeyIdentifier = keyid,issuer
extendedKeyUsage = serverAuth
```

The shell substitutes the real domain. On macOS and Linux, `chmod 644 data/tls.key` follows the signing step.

**The domain or token may be wrong.** Both values come from the tunnel's **Connection** panel. **Domain** has a form like `abcd1234.tunnel.anthropic.com`, and the eye icon reveals **Token** (`eyJ...`). After creating `mcp-tunnel/config` and `mcp-tunnel/data`, export them as `TUNNEL_DOMAIN` and `TUNNEL_TOKEN`.

**The `cloudflared` service needs checking.** It runs a digest-pinned `cloudflare/cloudflared` image and picks up `TUNNEL_TOKEN` from the environment. Its command should be `tunnel --no-autoupdate run --url http://localhost:8080`, and `network_mode: "service:mcp-proxy"` should be present so that it shares the network of the proxy container.